Computing year-over-year growth for each business unit takes two years of figures, so the S&P Global tear-sheet skill in anthropics/financial-services has Claude request segment revenue for the last 2 fiscal years. That request is optional in effect: when no segment data can be obtained, the tear sheet omits the table instead of showing an empty one. The table in question is the Revenue & Segment Breakdown on the Equity Research Tear Sheet.